Olu is testing Claude Desktop for an accounting practice. He has entered a region and an Amazon Bedrock API key, and he plans to leave the models blank because he expects the app to ask AWS which ones are available.

That lookup cannot happen with his provider. He is configuring Claude Desktop on 3P (third-party inference) with Amazon Bedrock Mantle, the Anthropic-native API surface of Amazon Bedrock. Mantle has no model-list endpoint, so model discovery is not available and the administrator has to name the models. The configuration key `inferenceModels` is required. In the in-app configuration window (**Developer > Configure Third-Party Inference…**), Olu goes to **Models** and adds at least one **Model list** entry before he clicks **Export** and deploys the file with MDM.